**Hi! A teammate set up client-side fallback for our Claude integration and then moved teams. I keep wondering how it knows, several messages later, that a different model took over after a refusal. Does something remember that?**

Something does, and it's called the fallback state. On Claude Platform, a conversation should remain with the model that answered once the requested model has declined, and client-side fallback uses its fallback state to keep it there. If Claude Sonnet 5.6 refused and Claude Sonnet 5.5 replied, the fallback state is what keeps the following turns on Claude Sonnet 5.5.

You may also run into the term sticky routing. That is the server-side fallback mechanism for the same job, so it isn't the one to look for in your client-side setup.